**Check your own side before bothering the garden center**

A plant-care advice widget stopped renewing credentials for a garden center after an attempt came back with `invalid_grant`. The developer has already drafted an email asking the owner to approve the app again.

The email can wait. In Linked billing, which belongs to Claude Platform OAuth (a beta service), a customer who approved `offline_access` has a connection with a refresh token. Two refresh outcomes are reasons to link such a customer again: a refresh that returned `invalid_grant`, and a failed refresh that made the app stop refreshing that customer. Both come with a precondition. The developer must first rule out a suspension and a cause on the app's own side.

Only when both are excluded does relinking follow: unlink the garden center if its profile shows **Linked**, then have it approve again with the same user profile and scope.